"Continue from where you stopped" is the prompt that a language course builder sends whenever a long lesson gets cut off. The developer then trims overlapping sentences with string matching.

Resumable Messages fits this need. It is a beta feature that a request enables (header `resumption-2026-10-08`), and it lets a developer resume a turn after its response pauses, with or without streaming. Supported models include `claude-sonnet-5-6` and `claude-haiku-5-5`.

At `max_tokens` or the server timeout, `content` holds the complete blocks, and `stop_details.resumption` holds a token when its type is `available`. A resuming stream sends the unfinished block again and labels the overlap:

```sse
event: content_block_delta
data: {"type": "content_block_delta", "index": 0, "replayed": true, "delta": {"type": "text_delta", "text": "An ind"}}
```

The display skips replayed output that it already showed. The beta spans the Claude API, Claude Platform on AWS, Google Cloud, Microsoft Foundry and Amazon Bedrock (not AWS GovCloud; bedrock-runtime through InvokeModel only).